Rafael inherited a Claude Code plugin with a `.lsp.json` file declaring a language server named `gopls`. He prefers keeping configuration in the manifest, `.claude-plugin/plugin.json`, and wonders whether he must delete the old file first.

He doesn't have to. The manifest's `lspServers` key accepts the same server map inline, a path to a JSON file, or an array of those:

```json
{
  "name": "my-plugin",
  "lspServers": {
    "gopls": {
      "command": "gopls",
      "args": ["serve"],
      "extensionToLanguage": { ".go": "go" }
    }
  }
}
```

Servers listed under `lspServers` are added to those in `.lsp.json`. The exception is a shared name: since both places define `gopls`, the manifest's version replaces the one in `.lsp.json`. Any differently named servers in `.lsp.json` remain.